When a request to `auth.claude.com` unlinks a customer in Claude Platform OAuth linked billing (beta), the app has to prove its own identity. It does so with a JWT addressed to the value set as the app's **Expected audience**. Anthropic's samples get this token in one of two ways: from a file whose path is in the `CLIENT_ASSERTION_FILE` environment variable, or from a value pasted over the placeholder `YOUR_CLIENT_ASSERTION_JWT`. The JWT is called a client assertion, and it is the app's client authentication.